# Code review: a shell step that archives a federation issuer

**Change under review.** A cleanup script adds a call to the Claude API's beta Archive Federation Issuer endpoint, which archives an identity provider registered for the organization's workload identity federation:

```bash
curl https://api.anthropic.com/v1/organizations/federation_issuers/$FEDERATION_ISSUER_ID/archive \
    -X POST \
    -H 'Content-Length: 0' \
    -H 'anthropic-version: 2026-10-21' \
    -H "Authorization: Bearer $ANTHROPIC_API_KEY"
```

The author notes that `ANTHROPIC_API_KEY` is currently filled with the team's Admin API key.

**Method and path: approved.** The route is `POST /v1/organizations/federation_issuers/{federation_issuer_id}/archive`, and the URL follows it. Sending an empty POST with `Content-Length: 0` is the right form for this call.

**Credential: must change.** The bearer header is correct, but the value behind it is not. This endpoint does not take Admin API keys. Fill the variable with an OAuth access token that has the `org:admin` scope, from `ant auth login --scope org:admin` or from a workload identity federation rule.

**Headers: approved.** The string header `anthropic-version` is optional, and keeping it is fine. The author asked whether `anthropic-beta` has been forgotten. That header, an array of AnthropicBeta values, is optional too, so the script may omit it.

**Error handling: missing.** The script ignores failures. It should look at the HTTP status and, for an error, read `error.details.error_code` from the body. A 403 from this endpoint can carry the code `sandbox_egress_restricted`. A 400 is returned when a non-archived federation rule still references the issuer. The general HTTP errors that apply to every method can occur as well, so the script needs a fallback branch that prints the status and body.